A restaurant owner tells Tomás, an independent advisor, that she never understood what her last firm charged her in total. Tomás wants his pitch to make the cost plain.

The investment-proposal skill in Anthropic's anthropics/financial-services repository, part of the meeting-prep-agent plugin, gives cost its own one-page section, "Fee Structure". It has five parts. The advisory fee schedule comes first, shown in tiers if the firm's fees are tiered. Underlying fund expenses follow. A total all-in cost estimate comes next, and this figure speaks to the owner's complaint. The section then shows how the fees compare to industry averages. Last is the value proposition, which the skill describes as "what they get for the fee". Tomás can walk her through the page from his own fee down to the services it pays for.